**Q: Someone told me that in Anthropic's Small Business plugin, the description alone decides whether a skill fires, no matter how good the steps are. Is that true?**

Yes. The plugin's skill authoring reference calls the description the only thing that decides whether a skill fires, so getting it right matters more than anything in the body. It needs two halves: what the skill does, stated concretely in the third person, and when to trigger, in the business owner's actual phrases. If the owner says "the carrier file," the description says carrier file.

"Reconciles commission data." is the reference's bad example. Its good version includes "Use whenever the owner mentions commissions, the carrier file, reconciling what they're owed, or says the monthly statement came in." Generic phrasing leaves the skill unused while the owner does the task by hand.